A consultant setting up a client's Anthropic organization has created an access group with Terraform and now wants to grant it roles in the same file. That part can't be done on this resource. In the Anthropic Terraform provider (public beta), the `anthropic_beta_rbac_group` resource has an attribute named `role_ids`, a List of String holding the RBAC (role-based access control) Role IDs attached to the group, but it is read-only.

The reason is that role attachment is managed in the admin settings and is read-only on this API. The consultant therefore defines the group in Terraform with its `name`, attaches roles in the admin settings, and uses `role_ids` only to see which roles are attached. A `null` there means role data was temporarily unavailable and calls for a retry.